**The `--all-versions` flag of `mcp-publisher status`**

`--all-versions` makes `mcp-publisher status --status deleted` apply to every version of a server in the Model Context Protocol (MCP) Registry, which is currently in preview. The command takes the server name and no version number:

```bash
mcp-publisher status --status deleted --all-versions --message "Project archived" \
  io.github.my-username/my-server
```

All versions of `io.github.my-username/my-server` then have the `deleted` status, which hides them from discovery while the metadata is preserved.